**Q: I've wired one agent to our CRM, our marketing automation product and our messaging platform, and it keeps calling the right sort of operation on the wrong platform. Has anyone written about this?**

Anthropic uses this scenario to illustrate specialization in its January 23, 2026 article "Building multi-agent systems: When and how to use them." In the example, an integration system spans CRM, marketing automation and messaging platforms, and each platform has 10-15 relevant API endpoints. A single agent with 40+ tools often struggles to select correctly and confuses similar operations across platforms.

According to Anthropic, splitting the work among specialized agents with focused toolsets and tailored prompts resolves the selection errors. An orchestrator agent then routes each request to the right specialist, and the article cautions that misrouting leads to poor results.